A video studio's developer exposes a rendering step through a Model Context Protocol (MCP) server. Renders take a long time, so he wrote one tool that starts the job and another that reports progress, and he maintains the glue between them himself.

MCP has an official extension for this kind of work, called Tasks. Its identifier is `io.modelcontextprotocol/tasks`, and it provides asynchronous task execution for long-running operations. To adopt it, he reviews the extension's specification and implements its protocol requirements. Both sides must opt in: the client uses Tasks only if client and server each declare support in the `extensions` field of their capabilities. A client makes that declaration in the `io.modelcontextprotocol/clientCapabilities` sent in each request's `_meta`, and it reads the server's `extensions` from the `server/discover` response.